The `cold-start-interview` skill of the litigation-legal plugin, in Anthropic's claude-for-legal repository, tells users that the practice profile it writes at setup can be changed by asking in plain words. Its examples are "update my playbook to prefer X" and "change my escalation threshold to Y", and it says the relevant skill will write the change. To re-interview just one part of the profile, it offers this command:

```
/cold-start-interview --redo <section>
```